An admin on a Claude Enterprise plan who hopes to script changes to a team's shared monthly budget through the Admin API can't do so during the beta. The Admin API doesn't offer pooled group budgets, the shared amounts that all members of a group draw from. Organization settings is the only place to manage them, and this restriction is a limitation of the beta.